Kickoff text for a scheduled agent must use relative dates, never literal ones. This rule is in the CLAUDE.md project file for the `launch-your-agent` Claude Code skill, in the anthropics/launch-your-agent repository, and it applies to scheduled deployments on Claude Managed Agents. A literal date written into the kickoff would be repeated unchanged, since the deployment replays its starting events verbatim. Those events are the deployment's `initial_events`.